**Updating a Claude Tag domain entry: `POST /domains/{domain_id}`**

`POST /domains/{domain_id}` is the Claude Tag API request that updates one domain entry in a Bundle and returns it. The path is relative to `https://api.anthropic.com/v1/organizations/claude_tag/bundles/{bundle_id}`. The body takes `match`, `action`, or both: `match` selects the requests that the entry applies to, and `action` is `{"type": "allow"}` or `{"type": "block"}`. The Claude Tag API is in beta and is available to Claude Enterprise organizations only.

```
POST https://api.anthropic.com/v1/organizations/claude_tag/bundles/{bundle_id}/domains/{domain_id}
```